Two administrators editing the same Claude workspace can undo each other's work through a retry. If one person's script resends an earlier update after the other person has adjusted `input_tokens_per_minute`, and the resent body names that limiter type, the in-between adjustment is replaced. Limiter types absent from the body keep their values. Apart from that overwrite, repeating the call is safe, as every entry states an absolute value or clears one. This is how retries work on the Rate Limits API's Set Workspace Rate Limits endpoint, which is not available on Claude Platform on AWS.